**Choosing the credential field by event type**

Code that pulls a Claude Tag Bundle credential's `id` out of Activity Feed events has to check the event type first. For `ccr_agent_proxy_rule_deleted`, when the credential was deleted with the Claude Tag API (beta, Claude Enterprise only), the value is in `cascade_trigger_credential_id`. For a credential's `ccr_agent_proxy_rule_created` or `ccr_agent_proxy_rule_updated` event, it is in `injected_credential_id`. For `ccr_agent_proxy_credential_created`, `ccr_agent_proxy_credential_updated` and `ccr_agent_proxy_credential_deleted`, read `credential_id`.